A corporate librarian wants to try a tutorial that reads a pile of documents once and then answers questions from notes, and she needs to know what to request from IT first. The tutorial is the knowledge-wiki quickstart, in the `managed-agents/knowledge-wiki` folder of the anthropics/claude-quickstarts GitHub repository. Everything in it runs on Claude Managed Agents, which is in beta, and it uses four parts of that product: memory stores, agents, sessions and dynamic workflows. The wiki itself is plain markdown kept in a memory store. According to the quickstart's setup file, `skill.md`, Managed Agents is enabled by default for API organizations, and the SDK sends the beta headers itself, so she adds none by hand. The machine she uses needs Python 3.11 or later.